Brand Voice, Tribe AI's plugin for Claude Cowork, assigns a purpose to each MCP connector, its links to outside platforms. Atlassian provides deep Confluence search and Jira context. Box covers cloud file storage, where official brand docs, shared decks and style guides often live. Microsoft 365 covers SharePoint, OneDrive, Outlook and Teams. Figma supplies brand design systems, including color, typography and design tokens. Gong supplies sales call transcripts and analysis, and Granola supplies meeting transcripts and notes.